**Listing works, uploading is refused**

A key that lists plugins without trouble is evidently recognized, so a refusal on upload may point to its scopes: it could hold `read:plugins` without `write:plugins`. The Plugins API for Claude Enterprise reports a missing required scope as `403`. An unrecognized key, or a request with no `x-api-key` header at all, is a different failure and gets `401`.